A freelancer inherits a Ruby invoicing tool that has Claude turn timesheets into line items. The client asks for a record of each Claude request, and the freelancer doesn't know whether the Anthropic gem should be added or updated.

OpenTelemetry tracing in the Anthropic Ruby SDK provides that record as a span, one per request, and setup begins with the latest gem. The `Gemfile` decides the command. When it doesn't list `anthropic`:

```bash
bundle add anthropic
```

When `anthropic` is already there:

```bash
bundle update anthropic
```

A separate check covers OpenTelemetry itself. If the application doesn't use the OpenTelemetry SDK yet, install it with a console exporter, which prints spans:

```bash
bundle add opentelemetry-sdk
```

The invoicing tool lists `anthropic` and has no OpenTelemetry code, so the freelancer runs `bundle update anthropic` and then `bundle add opentelemetry-sdk`.